The canva-creator skill in Anthropic's small-business plugin handles a campaign in five sequential stages, each gated by the business owner's approval. The approved content brief is the starting input, and the skill writes the flow this way:

```
brief → calendar → asset inventory → Canva designs → copy → HubSpot staging
```

Stage 1 is the posting calendar, followed in order by the asset inventory, the Canva designs, the copy, and finally HubSpot staging as Stage 5.